**Q: I keep hearing "prompt engineering" while learning to use Claude on Vertex AI. Does it just mean writing one really clever prompt?**

No. In Claude Academy's course Claude with Google Cloud's Vertex AI, prompt engineering means taking a prompt you have already written and improving it so that it gives more reliable, higher-quality outputs. The work is iterative. You start with a basic prompt, evaluate how it performs, and then systematically apply engineering techniques to improve it. If you wanted Claude to produce meal plans for athletes, for instance, you would write a plain first version, test it against your criteria, and then refine that version based on what the evaluation showed.